Preventing a thundering herd, where many clients retry at the same time, is the goal of an example action item from Anthropic: adding exponential backoff with jitter for 429 (rate limit) responses. Exponential backoff lengthens the wait after each failed attempt, and jitter randomizes it. Anthropic offers this item as the kind of concrete task a team gets from Claude in place of a generic "implement error handling," in the October 27, 2025 article "How to integrate APIs seamlessly."